**Quantifiable targets for Claude tasks**

A quantifiable target is a stated goal that Claude can check on its own, without asking the engineer. Claude Academy's AI-native SDLC playbook makes stating one a step in setting up a feedback loop, its term for Claude verifying its own work. The playbook gives three examples:

- "All tests in test_status.py pass"
- "the screenshot matches the attached mock"
- "the endpoint returns 200 with the new field"